**Code review question: my dispatcher for the browser use tool only has cases for members we enabled. What should the fallthrough do?**

Return an error result. With the Claude API's browser use tool (`browser_toolset_20260801`), disabling a member through `configs`, for example `"left_mouse_down": {"enabled": false}`, removes it from the definition Claude receives. That removal carries no guarantee, on any supported model such as `claude-opus-5-5` or `claude-sonnet-5-5`, that Claude never names the member in a call.

Your application runs every browser call itself, so your dispatcher has to be ready for that case. When a call names a disabled member, answer it with an error result instead of leaving it unhandled. The same applies to the members that are disabled by default: `javascript_exec`, `file_upload`, `read_console`, and `read_network`.